**Briefing: How the procedure-coding Skill Ends a Search and Shapes Its Answer**

*Subject.* The procedure-coding skill, kept at `plugins/healthcare/skills/procedure-coding/SKILL.md` in Anthropic's anthropics/healthcare GitHub repository, instructs Claude to convert visit notes or operative reports into claim-ready CPT and HCPCS Level II procedure codes. This briefing covers the limit that it sets on lookups and the form that it requires for the result.

*Search limit.* Claude first lists the billable services in the note and then looks up a code for each item. One or two searches per item is considered enough. When the first results lack the right code, Claude is to refine the query a single time, drawing more specific wording from the note itself. After that second attempt it either commits to a code or moves on to the next item. Looping on the same item is not allowed.

*Answer format.* Step 3, titled "Output", applies once the tool calls are finished. The reply is a bare list of the codes that belong on the claim. Each code occupies its own line, each is listed only once, and no other text accompanies them.

*Excluded code families.* Step 3 also bars two patterns from that list, J#### and Q####, meaning the letter J or Q followed by four digits. Someone reading the result should expect neither pattern to appear among the claim codes.